**Worked example: a CI job that runs Claude Code through a proxy under CMEK**

A team on Claude Platform uses customer-managed encryption keys (CMEK), so its own key encrypts data such as message content. Its CI job runs Claude Code through an internal proxy, set with a custom `ANTHROPIC_BASE_URL`.

When Claude Code connects through an LLM gateway or proxy in this way, CMEK does not apply to Claude Code's operational telemetry. The team decides to turn that telemetry off and sets both variables in the job:

```bash
export ANTHROPIC_BASE_URL="https://llm-proxy.example.com"
export DISABLE_TELEMETRY=1
```

The engineer then looks at other data that sits under Anthropic's key. The features that store such data stay available under CMEK, and only some can be turned off in **Settings**.

- **Audit logs, the Activity Feed, and telemetry network traffic such as OpenTelemetry.** These stay under Anthropic's key so that a customer can maintain compliance even if its own key can't be used.
- **OpenTelemetry destination settings.** Anthropic's key encrypts the destination's name, endpoint URLs, and request headers.
- **Claude Console feedback.** Ratings and comments that members choose to send with the **Feedback** option are encrypted with Anthropic's key. No setting turns the option off.
- **Account data.** Names, email addresses, and profile pictures of the organization's users are among the account data under Anthropic's key.
- **Preserved records.** In three narrow cases Anthropic can preserve specific records, and the customer's key doesn't encrypt them.

The job's notes record that `DISABLE_TELEMETRY` was set to `1` for Claude Code's operational telemetry, and they list the five items above separately.